`plan-next-step` belongs to the Sales Pipeline for GoHighLevel plugin in the Claude plugin marketplace and works on one deal at a time. The skill reads everything about that GoHighLevel deal and says the next step to take, with a message or task ready. According to its description, it applies when someone asks what to do with a deal, how to move it forward, or for a deal summary.